An on-call engineer who wants each Claude Managed Agents session's status, agent, name, ID, cost and tokens in/out at a glance can get them with no code at all. A session list in the Console shows those values, narrows by status or created, and finds a session by ID. Access is limited to Developers and Admins. Choosing **Managed Agents** and then **Sessions** in the Console sidebar opens this tool, the Console session viewer.